An architect at an energy company expects skilled attackers who will reword their attempts until a pattern list no longer matches. He wants to know what lies beyond a single filter on the text his agents receive.

Anthropic's guide "Zero Trust for AI agents" covers this in its Advanced tier, which it calls aspirational for most organizations and the baseline for those whose threat model includes sophisticated adversaries. For input sanitization, the Advanced capability is multi-layer validation with constitutional classifiers and spotlighting. The implementation has three parts:

- Run multiple detection methods in sequence.
- Use AI-based classifiers trained on adversarial examples.
- Apply spotlighting techniques that clearly delimit untrusted content.

Constitutional classifiers are specifically trained LLM guards that monitor both input and output. Spotlighting uses a known schema to help the LLM distinguish system instructions from user input, treating the user input as less trustworthy.